To help reviewers at a poetry-workshop app, a developer parses the record of each case that Anthropic sends, hunting for a field with what the user typed and what Claude answered. He finds status, dates, and IDs, but no conversation text.

No such field exists. In the Safety Cases API, a beta part of the Compliance API, Safety Cases and Safety Notices never hold a message's prompt or response. On Claude Platform, a Console Admin API key created while the API is available gets two scopes automatically:

| Scope | What the key can do |
| --- | --- |
| `read:compliance_review_cases` | List and read Safety Cases and Safety Notices |
| `write:compliance_review_cases` | Respond to a Safety Case |

The first scope fills his reviewers' queue, and the second sends their answer. To show the flagged message itself, his code needs a separate step: getting an access token.